# Reply to a colleague: switching models behind an MCP tunnel

You asked whether our internal documentation assistant has to stay on `claude-opus-4-6` now that it reaches its Model Context Protocol (MCP) server through an MCP tunnel on Claude Platform. It does not, as long as the replacement is a model that tunnels support.

Among the 4.x models, the supported IDs are `claude-opus-4-8`, `claude-opus-4-7`, `claude-opus-4-6`, `claude-opus-4-5-20251101`, `claude-sonnet-4-6` and `claude-haiku-4-5-20251001`.

The 5.x group is larger:

- Opus: `claude-opus-5`, `claude-opus-5-5`, `claude-opus-5-6`
- Sonnet: `claude-sonnet-5`, `claude-sonnet-5-5`, `claude-sonnet-5-6`
- Haiku: `claude-haiku-5-5`
- Fable: `claude-fable-5`, `claude-fable-5-1`, `claude-fable-5-2`
- Mythos: `claude-mythos-5`, `claude-mythos-5-1`, `claude-mythos-5-2`

`claude-mythos-preview` is supported too.

Our server is addressed by the hostname it received under the tunnel domain, `docs.<your-tunnel-domain>`. There are two ways to put that hostname to work: hand it to the Messages API through the MCP connector, as we do, or attach it to an agent in the Claude Console. In both cases the proxy, Anthropic's routing component inside our network, reads the hostname to choose the upstream server and validates that the upstream IP falls in an allowed range.

Three conditions apply to the feature with any model on that list. It is a research preview on the Claude API, its beta header is `mcp-client-2026-11-21`, and it is not eligible for zero data retention (ZDR).

You also mentioned a friend at another company who wants to try tunnels. The access request form is at https://claude.com/form/mcp-tunnels.